**`registerTool()` in the Workers scaffold**

`registerTool()` is the method for adding tools in the Cloudflare Workers MCP (Model Context Protocol) scaffold of Anthropic's `build-mcp-server` skill. The `remote-mcp-authless` template comes with a calculator example in `src/index.ts`, and the developer replaces it with calls like the one below, where `upstreamApi` stands for the service being wrapped. The API matches the skill's Express scaffold because the `McpServer` instance is identical.

```typescript
this.server.registerTool(
  "search_items",
  {
    description: "Search items by keyword. Returns up to `limit` matches.",
    inputSchema: {
      query: z.string().describe("Search keywords"),
      limit: z.number().int().min(1).max(50).default(10),
    },
    annotations: { readOnlyHint: true },
  },
  async ({ query, limit }) => {
    const results = await upstreamApi.search(query, limit);
    return { content: [{ type: "text", text: JSON.stringify(results, null, 2) }] };
  },
);
```